A freelance bookkeeper asks Claude for a client's new invoices, and the Zapier lookup returns nothing. No error appears. He wonders whether the client simply had a quiet week.

The Zapier reference in the build-connector skill of Anthropic's Small Business plugin treats that silence with suspicion. A disconnected app account, a deprecated trigger or action version and a reached task limit all share one failure signature: nothing errors, and the action just produces nothing. Since a broken connection looks the same as a quiet week, the reference sets a rule: "Empty output from a Zapier action is broken until proven empty." Before reporting "no records," Claude is told to check `inspect_zapier_actions`, the tool that shows currently enabled apps and actions. For a Zap, a standing automation on Zapier's side, the check is its run history.